Hoping to shrink spending on a server-log investigation agent, an engineer keeps the strong Claude model in charge and gives it an inexpensive assistant model to skim files. Total cost refuses to fall.

Measurements on representative benchmark evals explain the symptom: a strong lead pays roughly an order of magnitude in its own tokens to consume cheap help. Cheap tokens pay by substitution, where the cheap model does the work instead of the strong one. They never pay by addition, where a helper sits alongside a strong lead.

For an eval-driven cost-reduction search, the better experiment removes the pairing. He can test whether a cheaper model handles log investigations alone, or whether the strong model passes at lower effort, and then re-check cache health, since the cache is per-model. He should confirm the outcome on his own eval.